Some legacy systems need their behavior changed together with their code. That calls for a greenfield rebuild on a new architecture, and it adds work to defining the end state. Besides what a behavior-preserving cross-stack rewrite requires (runtime version, package set, language, frameworks and architectural conventions), the team should write a detailed behavioral spec for the new system and agree on it with user groups. Anthropic's forward deployed engineers, in their code modernization guide dated September 23, 2026, call this type a reimagine modernization.